**Stopping a BigQuery job or clearing its metadata**

Stopping a job in BigQuery is a best-effort operation, requested with `POST /projects/{p}/jobs/{jobId}/cancel`, where `{p}` is the project. Removing the metadata of a job that has finished is a separate call, `DELETE /projects/{p}/jobs/{jobId}/delete`. Both requests accept `location` as a parameter. In the endpoint reference of the bigquery-api skill, part of Anthropic's claude-tag-plugins repository, the first call is the method `jobs.cancel` and the second is `jobs.delete`.